# Draft Review: A Vague AI Diligence Statement

An AI diligence statement tells readers what role AI had in a piece of work and who takes responsibility for it. A colleague who used Claude on a market report submitted this draft for comment:

```
AI contributed to this work. An AI assistant was used and the output was checked.
```

The review measures the draft against the five elements that a statement should include: what AI assisted with, which AI tool was used, what the author reviewed along with their general involvement, what the author changed, and who is responsible.

**Comment 1, on "AI contributed to this work."** A reader learns nothing useful from this phrase. Replace it with the specific tasks, whether drafting, research synthesis, data analysis, editing, or formatting.

**Comment 2, on "An AI assistant."** Identify the model or platform. "Claude" is more informative than a generic label. If you used more than one tool, say so.

**Comment 3, on "the output was checked."** Explain how you drove the process, what context you gave the AI, and how you gave it feedback. Then describe the verification in concrete terms. Did you fact-check claims against primary sources, cross-reference statistics, or have a colleague review the output?

**Comment 4, on what is missing.** The draft has no account of your changes and no statement of responsibility.

The author's revision:

```
I used Claude for research synthesis and editing. I supplied the press
releases it worked from, gave feedback on each draft, and fact-checked its
claims against those releases. I rewrote the conclusions myself, and I
stand behind the final report.
```